Showing where RNA velocity estimates are uncertain on a UMAP plot starts with one number per cell. The scvi-tools skill in Anthropic's bio-research plugin gets that number, in its reference on the veloVI method, by averaging `velocity_std`, the uncertainty output of the trained model's `get_velocity` call. The unaveraged values are kept as a layer called `velocity_uncertainty`, while Scanpy's `sc.pl.umap` draws the per-cell average from the column `mean_velocity_uncertainty`.

```python
# Store uncertainty
adata.layers["velocity_uncertainty"] = velocity_std

# Visualize uncertainty
adata.obs["mean_velocity_uncertainty"] = velocity_std.mean(axis=1)
sc.pl.umap(adata, color="mean_velocity_uncertainty")
```